# Poll, push or webhook: what an MCP Events client must handle in each mode

An event type in the MCP Events extension (SEP-3415, Final, created 2026-10-05) advertises some subset of three delivery modes. When several are offered, these differences affect the client's design. The current specification is authoritative if it has moved on from the SEP.

| | Poll | Push | Webhook |
| - | - | - | - |
| Where the `EventOccurrence` appears | Entry in `events[]` | Params of `notifications/events/event` | Body of the event delivery |
| Extra content | None per event | Subscription ID in `_meta` | Control bodies that are not events |
| Position to resume from | Response-level `cursor` | Per-event `cursor` | Per-event `cursor` |
| Signal on removal or breaking change | No subscription to end | `notifications/events/terminated` | `terminated` envelope |

**With poll, the SDK runs a loop.** It calls `events/poll` with `{name, arguments, cursor}` every `nextPollMs`, the server's recommended interval, and receives `{events[], cursor, truncated, hasMore, nextPollMs}`. No LLM tool call is involved, and the LLM runs only for a non-empty `events[]`.

**With push or webhook, track the cursor per event.** The optional `cursor` gives the subscription's position after that event, or `null` if the type has no replay.

**Consider how breaking changes surface.** If a type is withdrawn, or its `inputSchema` or `payloadSchema` changes incompatibly in place, the server SHOULD terminate push and webhook subscriptions. It MUST NOT do so for purely additive changes. Poll clients get `NotFound` for a removed name. An in-place change reaches them as `Unsupported` only if the server chose (it MAY) to encode a schema epoch in its cursors and reject stale ones; otherwise they notice on their next `events/list`.